**Help desk reply: an MCP server whose DNS name belongs to someone else**

> *Request:* Our agent on self-hosted Claude Managed Agents points at `tools.partner.example`, which is in `mcp.allowed_hostnames`. The name resolves to `172.16.4.9`, and another group runs its DNS. Saving worked, but the agent has no tools from it. Should we try `http://` instead?

**Why the tools are absent.** Your server's default is to connect to an allowed Model Context Protocol (MCP) hostname only at a public address. This name resolves only to a private one. In that situation the agent can be saved, but its MCP tools are missing.

**On `http://`.** That isn't an option. An agent's MCP server URL must use HTTPS unless the host is a loopback address.

**Which fix applies.** A private MCP server can be allowed by hostname or by IP address. The hostname route is for names that resolve into `10.0.0.0/8`, `172.16.0.0/12`, or `192.168.0.0/16` and whose DNS records you control. Your address is in range, but the records aren't yours. The IP route covers that case, along with servers in any other range.

**What to do:**

1. Decide whether you trust every other MCP server on your allowlist. They can redirect requests to a listed address, so stop here if you don't.
2. Check that the MCP server's certificate includes `172.16.4.9`, which is required.
3. List the address and apply the change:

   ```yaml
   mcp:
     allowed_hostnames:
       - 172.16.4.9
   ```

4. Use the address in the agent's MCP server URL.